A developer who wants a refused request tried again on a different model, with a single response coming back, can have the Claude API handle the retry. This works for `claude-opus-5-6`, `claude-opus-5-5`, `claude-opus-5`, `claude-sonnet-5-6`, `claude-sonnet-5-5`, `claude-fable-5-2`, `claude-fable-5-1`, `claude-fable-5`, `claude-mythos-5-2` and `claude-mythos-5-1`. Both the Claude API and Claude Models on Google Cloud (Anthropic managed) offer it at beta status. The feature is called server-side fallback: set `fallbacks` on the request and send `server-side-fallback-2026-07-01` as the beta header.